`base64.b64encode` is the Python call that prepares a local PDF for the Claude API. Open the file in binary mode with `"rb"`, read its bytes, encode them, and call `.decode()` so that the result is a string. That string becomes the `data` value of a document block whose `source` has type `base64` and media type `application/pdf`. The Claude Cookbook's Citations notebook prepares its PDF this way before sending it to `claude-sonnet-5-5` with the Anthropic Python SDK.

```python
import base64

pdf_path = "data/Amazon-com-Inc-2023-Shareholder-Letter.pdf"
with open(pdf_path, "rb") as f:
    pdf_data = base64.b64encode(f.read()).decode()
```